**Q: Commits from my Claude Code cloud sessions end with a `Claude-Session:` line and a URL. I never asked for that. Where does it come from, and can I stop it?**

It comes from Claude Code itself. In a cloud session, Claude Code instructs Claude to add a git trailer, a metadata line at the end of the commit message, in this form:

```
Claude-Session: <url>
```

The link points to the session's transcript on claude.ai, which lets a reviewer open the run behind the commit. To turn off the trailer instruction, set `attribution.sessionUrl` to `false`. The setting has to be in a settings file that the cloud session reads; `~/.claude/settings.json` on your own computer stays on your machine and isn't part of the repository clone.